**My Claude project is at the tag limit. Do I need one call to remove a tag and a second to add the new one?**

One call is enough. A project can have values for at most 16 tag keys, and Update Project Tags in the Claude Admin API checks that limit against the result of the request. A swap therefore fits in a single body:

```json
{"tags": {"region": null, "team": "design"}}
```

Here `null` removes the value for `region` while `team` gets one, leaving the count at 16. Remember that archived keys count toward the 16. The endpoint is `POST /v1/organizations/apps/projects/{claude_project_id}/tags`, in beta for eligible Claude Enterprise organizations.